Tiling, grid overlays and resize algorithm choice are three techniques that gave no consistent uplift in Anthropic's internal computer use evaluations, reported in its May 13, 2026 guide for the Claude 4.6 family and Opus 4.7. Splitting a screenshot into quadrants or regions and sending them separately did not improve click accuracy. Overlaying a visual coordinate grid produced no reliable gains. PIL LANCZOS, sips and other common resize algorithms produced identical results. Anthropic notes that results may vary depending on the specific situation.